The rollout order for end-customer zero data retention (ZDR) on Claude Platform has three stages. First, check that ZDR access is on. Second, mark the eligible end customers (your company's own customers) on their user profiles. Third, move their traffic to the workspace with ZDR. Hold off on telling an end customer that ZDR applies until access is on and you have recorded their eligibility, marked them, and moved their traffic.